The bucket's own region isn't what decides where you audit access to an Amazon S3 bucket connected to Enterprise Frontier Safeguards (beta) on Claude Platform. Wherever the bucket is, the region to use is `us-east-2`. Switch to that region in AWS CloudTrail and open **Event history** to see who has been reaching the bucket through the IAM roles from your setup.